A developer supporting a payer's legal team has npm pointed at a company registry, and a copy of a document parser already sits somewhere on his machine. He wants to know which copy gets used and whether his npm settings will interfere. The documents server of the Contract Reasoning skill, part of Anthropic's Claude for Healthcare plugin, can find liteparse (its extractor for scans and Office files) in three places: at `$LITEPARSE_PATH`, in the server's own `node_modules`, or as `lit` on the PATH. It reports which one it found in `extractor`, so he can check that value. As for the registry, the server's `.npmrc` pins the public npm registry. Running `npm install` in `<plugin>/servers/documents` therefore behaves the same whether or not his global npm config points somewhere else.